A travel agency's trip-planning assistant runs on Claude Managed Agents, and each conversation has a spending limit. Partway through a long itinerary, the customer types "add a day in Lisbon" and the backend receives a 400 error, although a tool approval sent seconds earlier went through.

The session has hit its session budget, the hard spend ceiling that Managed Agents (beta, header `managed-agents-2026-04-01`) lets you set at creation. At or over that ceiling, a session takes only events that settle work already underway:

* `user.tool_confirmation`
* `user.tool_result`
* `user.custom_tool_result`
* `user.interrupt`

The customer's text arrives as a `user.message`, which would begin new work, so it is refused, and the 400 error names the four permitted events. The backend can hold the message, change or remove the budget through a session update, and then send it.